The "minimum realtime media UX checklist" in the partner-built Zoom plugin, from the anthropics/knowledge-work-plugins repository, lists the controls and views a Flutter Zoom Video SDK app should include for practical two-device validation. There are seven items: join/leave session, local mic mute-unmute, local video on-off, camera switch, speaker toggle, remote participant video tiles, and an event log panel with timestamps.